An events agency opens a new grouping of Zoom whiteboards for each conference it plans, files boards into it, takes misplaced ones out, and deletes the grouping when the event is over. Kwame, the agency's only developer, hopes he can automate this without collecting a separate permission for each step.

One classic OAuth scope, a named permission that a Zoom app requests, handles all of it. The reference in the partner-built Zoom plugin for Claude (anthropics/knowledge-work-plugins) gives `whiteboard_project:write`, for a user's projects, and `whiteboard_project:write:admin`, for the account's, the same five APIs: Create a new project, Update project basic information, Delete a project, Move whiteboards to a project, and Remove whiteboards from a project.

As the API lists match, Kwame's only decision is reach. He picks the admin form if the automation manages projects across the agency's account.